Renu maintains internal tooling for a small game studio and has built an add-on for Claude Code that her teammates use every day. She wants to offer it to Anthropic's collection so others can install it. Her first instinct is to open a pull request against the anthropics/claude-code repository, since that repository has a `plugins` folder with its own README.

That README sends her elsewhere. It says Anthropic's Claude Code plugins are developed in a separate GitHub repository, claude-plugins-official, found at https://github.com/anthropics/claude-plugins-official, and that new plugins belong there. A plugin, in Claude Code terms, is an extension that adds slash commands, agents, hooks or MCP servers. Renu therefore prepares her contribution against anthropics/claude-plugins-official and leaves the claude-code repository alone.